**Enterprise admin here. When do certified queries in Claude Data switch on by default?**

For most Claude Enterprise organizations, certified queries turn on by default on January 6, 2027. Anthropic's changelog says "most" Enterprise organizations, so that date is not stated for every one of them. Certified queries are the official queries that your data team has approved and certified for reuse in new dashboards, and any chart built on one carries a badge. The January 6, 2027 date applies to certified queries only. Live sharing, a separate Claude Data feature, stays off by default on Enterprise plans.